`coworkEgressAllowedHosts` left unset took on a new effect in the Code tab with Claude Desktop v4.16336.0 (2026-11-03), in third-party (3P) deployments. On devices whose only configuration is a local file, even one copied by a script, shell commands can reach the network when this key is unset and `blockReadsOutsideWorkingDirectories` is off. An empty list is different from an unset key: it still blocks them where Claude Code's sandbox runs.